A product-catalog enricher for a hardware wholesaler uses a very large output schema. Thousands of test requests pass without an error, so the developer assumes the substitute model is ready too. Then a refused request comes back unrescued.

Passing tests didn't prove that. With server-side fallback (beta, header `server-side-fallback-2026-07-01`), the Claude API doesn't reject a request up front when the requested model accepts its schema but the schema can't be enforced on the fallback model. If the requested model or a fallback model is later than Claude 5.5, the result can be a refusal with no further attempt, streamed or not.

Two example causes are a keyword that isn't part of JSON Schema and a request over the fallback model's schema limits. Those limits are stricter on Claude 5.5 and earlier models. The developer should compare the schema against each fallback model's limits.